`whiteboard_project:write` (for a user) and `whiteboard_project:write:admin` (for the account) are the classic Zoom OAuth scopes for viewing and managing whiteboard project information. The reference in the partner-built Zoom plugin for Claude lists the same five APIs under each: Create a new project, Update project basic information, Delete a project, Move whiteboards to a project, and Remove whiteboards from a project.